# Decision guide: does this Zoom endpoint list a `:master` scope?

Zoom's granular OAuth scopes are strings attached to API endpoints, and they can end in `:admin`, end in `:master`, or carry no suffix. The granular scopes reference in the partner-built Zoom plugin of the anthropics/knowledge-work-plugins repository does not list a `:master` variant for every endpoint. The cases below are worth checking before writing one into a scope list.

**If the call concerns a division,** use `:admin`, the only form listed for Zoom User Divisions endpoints. The scopes are `division:write:division:admin` (create), `division:read:division:admin` (get), `division:read:list_divisions:admin` (list), `division:update:division:admin` (update), `division:delete:division:admin` (delete), `division:read:member:admin` (list members) and `division:write:member:admin` (assign a division).

**If the call is Zoom Scheduler's "Get user",** the choices are `scheduler:read:user` and `scheduler:read:user:admin`.

**If the call fetches or revokes a token,** check which endpoint it is. "Get the user's ZAK" lists `user:read:zak` and `user:read:zak:admin`, with no `:master`. "Get a user's token" (`user:read:token`) and "Revoke a user's SSO token" (`user:delete:token`) both list unsuffixed, `:admin` and `:master` variants.

**If the call reads or updates presence status,** choose between the unsuffixed and `:admin` forms of `user:read:presence_status` or `user:update:presence_status`.

**If the call checks a user email or a user's PM room,** the same two forms apply to `user:read:email` and `user:read:pm_room`.

**If the call concerns collaboration devices,** `user:read:list_collaboration_devices` (list) and `user:read:collaboration_device` (detail) also stop at unsuffixed and `:admin`.